Not everything Claude does in Slack costs money under Claude Tag. No charge is made, and no limit is drawn down, for reading a channel or group DM, for deciding whether a reply is wanted, or for short answers based on what Claude already knows. Billing does apply once Claude starts a working session from the channel. That session is charged to the organization's usage balance under the category called channel work.